`ContentBlock` narrowing means getting from a generic Claude API response block to its specific variant, and the Java SDK supports two styles. The accessors `.thinking()` and `.text()` return `Optional<T>`, suited to `.ifPresent(...)` or `.stream().flatMap(...)`. The alternative is a boolean test with an unwrap, such as `isThinking()` and `asThinking()`; the unwrap throws when the block is another variant.

```java
block.thinking().ifPresent(t -> System.out.println(t.thinking()));

if (block.isThinking()) {
    System.out.println(block.asThinking().thinking());
}
```